`Name`, `Description` and `InputSchema` are the three fields of `anthropic.ToolParam` that Anthropic's sample manual loop sets to define a custom tool in the Claude Go SDK. `Name` takes a plain string, `Description` is wrapped in `anthropic.String`, and `InputSchema` is an `anthropic.ToolInputSchemaParam` whose `Properties` map holds one inner map per property. Since the schema is a map, struct tags play no part.

```go
addTool := anthropic.ToolParam{
    Name:        "add",
    Description: anthropic.String("Add two integers"),
    InputSchema: anthropic.ToolInputSchemaParam{
        Properties: map[string]any{
            "a": map[string]any{"type": "integer"},
            "b": map[string]any{"type": "integer"},
        },
    },
}
```